**Raw audio hooks in Zoom Video SDK for Windows: which ones exist?**

Three, all on `IZoomVideoSDKDelegate`, the interface that your delegate class inherits from to receive session callbacks. The Zoom plugin's raw audio capture guide, in Anthropic's knowledge-work-plugins repository, describes them this way:

- `onMixedAudioRawDataReceived` delivers all participants combined into one stream.
- `onOneWayAudioRawDataReceived` delivers one user's audio, along with an `IZoomVideoSDKUser*` for that user, and it requires special setup.
- `onSharedAudioRawDataReceived` delivers audio from a screen share.

All three receive an `AudioRawData*`, which exposes the PCM buffer, its length in bytes, the sample rate and the channel count.